After a robotics lab cleaned up old projects, its grant-tracking dashboard began showing more Claude spend with a blank project column. A researcher had kept coding on her own workstation against one of the projects that was removed.

The dashboard draws on the Usage and Cost Analytics API's beta report grouped by project and project tag (header `analytics-usage-cost-2026-08-24`). In it, some usage from Claude Code or Cowork running on a person's own computer appears in rows with no project ID when it's for a project that the person can't open. Those rows have no tag value either.

A project can be out of reach because it was deleted, because it lies outside the organization, or because it is another person's private project. The researcher's case matches the first. Such rows are expected, and the developer should include them when summing costs.